Amazon Bedrock, selected in Claude Code by setting `CLAUDE_CODE_USE_BEDROCK`, lacks every feature that requires a Claude subscription, such as cloud sessions and Remote Control. It also lacks web search, fast mode, the Advisor (deprecated, turning off starting in January 2027), Channels, the analytics dashboard, server-managed settings, and the `/design-sync` and `/import` commands. For web lookups on Amazon Bedrock, use the WebFetch tool with a specific URL.